The Messages API is the direct prompting interface for Claude models, and AWS users can reach it through three offerings: Amazon Bedrock, Amazon Bedrock (bedrock-runtime), and Claude Platform on AWS. The status is "Available" for all models on each one, so none of the three narrows the list of Claude models that the API supports.